# Scoping Brief: Work Items for Federating a Trust Domain with Anthropic

**Goal.** Let workloads in the SPIFFE trust domain `prod.example.com` authenticate to the Claude API through Workload Identity Federation (WIF).

**Assumption about the issuer.** The plan does not hinge on a vendor. Anthropic federates with SPIRE, the open-source reference implementation of the CNCF's SPIFFE standard, and equally with commercial SPIFFE-conformant products. The condition is that the implementation emits OIDC-compatible JWT-SVIDs, meaning SPIFFE identities issued as signed JSON Web Tokens.

**Work item A: expose the signing keys.** One of two deliverables is needed.

- An OIDC discovery endpoint at a publicly reachable HTTPS URL, for `discovery` mode. The URL is subject to Anthropic's URL field constraints, so review those before reserving a hostname.
- An exported JSON Web Key Set (JWKS), registered directly with Anthropic, for `inline` mode.

This brief selects `discovery` mode at `https://oidc-discovery.prod.example.com`.

**Work item B: align the issuer value.** The `iss` claim on the JWT-SVIDs has to equal the `issuer_url` registered for the federation issuer. Because this project uses `discovery` mode, the shared value is the discovery endpoint's public URL, so item B depends on the hostname settled in item A.

**Work item C: register with Anthropic.** Two registrations precede the first exchange:

1. the discovery URL, as a federation issuer
2. a federation rule matching the calling workload's SPIFFE ID

**Acceptance test.** A workload covered by the rule fetches a JWT-SVID with the audience `https://api.anthropic.com` and presents it to Anthropic's token-exchange endpoint.